Class 7, "Date-window mismatch", is one of eight classes that the data-consolidate skill in the Claude for Manufacturing plugin uses to explain why rows fail to find a partner when two datasets are joined on a key. It arises when the two inputs cover different date ranges. The skill's reference file illustrates it with a production export covering 1–31 August and an ERP pull covering 1 August to 3 September. Records from the days that only one side covers cannot match anything. The reference calls this "A coverage problem, not a data problem."